Someone who belongs to no Claude organization can still use a Claude account to log in to a note-taking app, as long as the app requests nothing except the account identifier, email address and name, and isn't limited to its developer's organization. The developer's side is stricter. Building signing in with Claude, a beta feature, takes a Claude Console organization on `api.anthropic.com`, the first-party Claude API.